**True or false: five claims about session threads in Claude Managed Agents**

Session threads (beta) are the per-agent threads of a Managed Agents multiagent session. The primary thread is the session-level event stream.

**"Session threads work only on the Claude API."** False. The beta also covers Amazon Bedrock, Claude Platform on AWS, and Claude Models on Google Cloud (Anthropic managed).

**"HIPAA eligibility varies by Managed Agents sub-feature."** False. Managed Agents is not eligible for HIPAA, and that applies to all of its sub-features, session threads among them.

**"Under `auto`, what I write can change a permission outcome."** True, with a limit. Your `user.message` events can lead the server to allow a call that it would have denied. A subagent's thread holds nothing that counts as your intent, though: your client posts no messages there, and messages from the primary thread's agent are excluded.

**"This Python loop suits any session."** False. Here `stop` is an idle event's `stop_reason`:

```python
for event_id in stop.event_ids:
    client.beta.sessions.events.send(
        session.id,
        events=[
            {
                "type": "user.tool_confirmation",
                "tool_use_id": event_id,
                "result": "allow",
            }
        ],
    )
```

Placed in a tool confirmation handler's event loop, it allows every listed call. It is meant only for sessions without custom tools that don't run in a self-hosted sandbox.

**"The idle event's list is the safest trigger for confirming a subagent's call."** False. Confirming a call before its event has arrived can return a 400 error. Wait for the call's own event on the primary stream, and answer it there if its `evaluated_permission` value is `ask`.